**`claude --permission-mode auto` for Code Mode background code**

`claude --permission-mode auto` starts a new Claude Code session in auto mode. Use it when Claude waits for Code Mode code and the session first started in a mode other than auto or `bypassPermissions`. Code Mode is the experimental feature in which Claude writes JavaScript that makes tool calls. Provided auto mode is available to you, exit and run the command with Code Mode on:

```bash
claude --permission-mode auto
```

Resuming the old session is not a reliable substitute, since on v2.1.331 or later Claude can keep waiting.